To save log space, a ski-rental chatbot records only the status number of failed Claude API calls. Its log now shows a few lines reading `403`, and the developer can't tell what to fix.

The discarded part is the useful one. The error body has a `message` field, and for a 403 Forbidden that text helps identify the cause. When an access requirement such as identity verification or a region restriction blocks a model that the organization can otherwise use, the message says what to do. In the rare case where the model server denies a request that passed the API's access check, the message is exactly:

```
Access to this model requires an access grant your request does not have.
```

The remaining cause is an operation that the credential's organization or workspace is not allowed. Logging `message` alongside the status keeps these clues.